**Side by side: how much beta wiring each Go tool feature takes**

Three Claude API tool features in the Anthropic Go SDK differ in their release status and in what must accompany them. The MCP connector links a request to an MCP (Model Context Protocol) server. Programmatic tool calling names the permitted callers of a custom tool. Input examples attach sample inputs to a tool definition.

| Feature | Beta | Where it is set | Companion |
|---|---|---|---|
| MCP connector | Yes | `MCPServers` on `anthropic.BetaMessageNewParams` | A `BetaMCPToolsetParam` in `Tools` naming the same server |
| Programmatic tool calling | No | `AllowedCallers` (`[]string`) on `anthropic.ToolParam` | `CodeExecutionTool20260120Param` in `Tools` |
| Input examples | No | `InputExamples` (`[]map[string]any`) on `anthropic.ToolParam` | The tool's own input schema |

The connector is the only row with beta wiring. Its request is sent with `client.Beta.Messages.New` and carries this line:

```go
Betas: []anthropic.AnthropicBeta{anthropic.AnthropicBetaMCPClient2025_11_20},
```

The constant alone does not finish the job. The server definition and the toolset are both required, and they are joined by the server's name.

The other two rows are ordinary struct fields, used without a beta namespace and without a header:

```go
AllowedCallers: []string{"code_execution_20260120"},
InputExamples:  []map[string]any{{"order_id": "A-1001"}},
```

The doubled braces in the second line are a slice that contains one map. That map is a single example input, here for a tool whose schema declares `order_id` as a string property. A developer who adds only these two fields to a tool stays on `anthropic.ToolParam`, while one who adds an MCP server switches to the beta request types such as `anthropic.BetaToolUnionParam`.